**Q: If I send my saved cursor on every MCP webhook refresh, won't the server replay events I've already had? I assumed it remembers my position anyway.**

Both worries are misplaced. In SEP-3415, the MCP Events Extension proposal created 2026-10-05, the `cursor` (an opaque, server-defined resume position) that you send when re-subscribing to an existing key is treated as your last persisted position. If the subscription is live and the cursor is at or behind the server's in-flight position, it is a no-op and delivery continues uninterrupted. If the subscription lapsed or the server restarted, delivery starts or restarts from it.

The server does not store the value beyond initiating delivery, so the client owns it. Always pass your last persisted cursor to `events/subscribe`. It is `null` for event types without replay.